**Making a Claude skill: two methods**

A Claude skill is a set of written instructions that Claude opens when a job matches it, and there are two ways to make one. In the first, you tell Claude upfront what you want the skill to do. In the second, you do the work first and then ask Claude to turn what you did into a skill. The skill-scoping exercise in Claude Academy's AI Fluency for Scientists (beta) course uses the upfront method.